The safety buffer in the inventory-planner skill of Anthropic's small-business plugin is added to lead time, and an item's days of cover (how long its stock will last) is compared against that sum.

```
buffer = min(30, max(7, lead_time_days ÷ 2))
```

The buffer is 7 days or half the lead time, whichever is larger, with a cap of 30 days. The cap matters on slow imports, where a 120-day lead time would otherwise produce a 60-day buffer. Past 30 days, the skill says, "the right answer is ordering more often, not ordering more."